**Q: As I understand it, a project's `.claude/settings.json` always beats my user settings in Claude Code, so I can't keep hooks disabled in a repo that says otherwise. Still true?**

Not for three particular settings. Claude Code 2.1.353 (December 18, 2026) changed these, when they are in your user settings, to win over a project's `.claude/settings.json`:

- `disableAllHooks`
- `disableSkillShellExecution`
- `"skipWebFetchPreflight": false`

For the third one, it is the `false` value that was named in the change. There is also a limit: these user settings do not win over `settings.local.json`. So `disableAllHooks` in your user settings holds against the project's `.claude/settings.json`, but a value in `settings.local.json` can still override it.